**Beyond pay and time off, what else does the HR plugin's policy lookup list? I'm thinking of things like home-office gear and conferences.**

Both of those appear in the policy-lookup skill of Anthropic's human-resources plugin. An equipment stipend falls under Remote Work, along with WFH (work-from-home) policy, remote locations and coworking. Conference policy sits under Growth, next to professional development budget and tuition reimbursement. Two further topics round out this group. Travel covers booking policy, per diem, expense reporting and the approval process, while Conduct covers the code of conduct, harassment policy and conflicts of interest.